Kofi had three local commits he hadn't pushed, and the Claude Code helpers he sent off in separate copies of the repository didn't see any of them. They were refactoring code that no longer matched his branch.

Those helpers are subagents running in their own git worktrees, and subagent worktrees use the same base branch as sessions started with `--worktree`. By default that base is the repository's default branch, which is the `"fresh"` value of the `worktree.baseRef` setting: the worktree starts from the default branch on the remote, usually `main`.

To have subagents build on his work, Kofi sets `worktree.baseRef` to `"head"` in his Claude Code settings. Worktrees then branch from his current local `HEAD` and carry his unpushed commits. The setting accepts only `"fresh"` or `"head"`, not a branch name.